After a board meeting, a company's in-house counsel learns that the point at which matters get escalated has shifted. She wants to update that one setting without sitting through setup again. The cold-start-interview skill of Anthropic's litigation-legal plugin offers two light routes for changing the practice profile, the file holding her setup answers. She can simply say something like "change my escalation threshold to Y" or "update my playbook to prefer X", and the relevant skill will write the change. If a whole part needs rethinking, she can re-interview only that part:

```
/cold-start-interview --redo <section>
```

Here `<section>` stands for the part she wants to revisit. Editing the config file directly is also an option.